Where do caching settings go when the item in question is a citable document sent to the Claude API? They are written as an object, such as `{"type": "ephemeral"}`, on the `search_result` block that holds the document. Adding the object is optional, as is the block's only other optional field, `citations`. The field that receives the caching object is named `cache_control`:

```json
"cache_control": {"type": "ephemeral"}
```